**The write access list hides a second, read-only grant**

The write access list, `repositories`, is the only place where a Claude Tag Bundle read shows a repository that has write access, even if a person also gave it read-only access in claude.ai. Remove it from that list alone and it surfaces in `read_only_repositories`. To take away both kinds of access, send both lists without it. This body does so for a doubly granted `acme/api`, keeping the other entries:

```json
{"repositories": ["acme/web"], "read_only_repositories": ["acme/docs"]}
```

The Claude Tag API is a beta for Claude Enterprise organizations only.